Showing Claude what better looks like requires a better version to show, and you produce it by hand: paste Claude's result into a document and revise it until it matches what you were hoping for. Sometimes the result needs no edits at all, and in that case the move is to try a harder input. This editing step follows the test run of a skill, the written instructions Claude opens for a matching job.